A developer maintains a shell script that assembles a morning briefing for a ski resort. She wants Claude to be able to ask for live conditions, and she has no SDK installed, only curl. The Claude Messages API lets a raw HTTP request declare tools, which are functions that Claude can ask the caller to run. She POSTs to `https://api.anthropic.com/v1/messages` with three headers and puts a top-level `tools` array in the body, next to `model`, `max_tokens` and `messages`.

```bash
curl https://api.anthropic.com/v1/messages \
  -H "Content-Type: application/json" \
  -H "x-api-key: $ANTHROPIC_API_KEY" \
  -H "anthropic-version: 2026-10-21" \
  -d '{
    "model": "claude-opus-5-6",
    "max_tokens": 16000,
    "tools": [{
      "name": "get_weather",
      "description": "Get current weather for a location",
      "input_schema": {
        "type": "object",
        "properties": {
          "location": {"type": "string", "description": "City name"}
        },
        "required": ["location"]
      }
    }],
    "messages": [{"role": "user", "content": "What is the weather in Chamonix?"}]
  }'
```

The headers carry the content type, the API key and the API version. The tool list itself lives in the JSON body.